**Q: Halfway through a task, my agent writes a helper function and I'd like Claude to call it. Do I have to restart the conversation with a longer tool list?**

No restart is needed. The Claude Messages API lets you append a message with `role: "system"` whose `content` holds a `tool_addition` block. That block carries the helper's complete definition, which is called defining the tool by value. The `tools` array stays as you first sent it, and the model can call the helper from that position onward.

The capability is in beta and needs the `inline-tools-2026-09-15` beta header. It works on models that support mid-conversation system messages, such as `claude-opus-5-6`, on the Claude API, Claude Platform on AWS, Claude Models on Google Cloud (Anthropic managed) and Microsoft Foundry. Keep at least one non-deferred tool in `tools` so the prompt cache still hits.